# How a Claude Desktop SSH session differs from a terminal login

Claude Desktop can run a Claude Code session on a remote machine over SSH. That session doesn't always behave like the shell you get from typing `ssh` in a terminal. Three differences concern the network.

The first is port forwarding, which makes a port on the remote machine available on your computer. Desktop leaves it off on its own connection. Viewing a remote dev server in a local browser therefore takes a separate command in a terminal on your computer, such as `ssh -N -L 3000:localhost:3000 devbox` for port 3000 on a host called `devbox`. The command stays silent once connected, and `http://localhost:3000` works while you leave it running.

The second involves shell startup files. Proxy and CA certificate variables set on the remote machine in `/etc/profile`, `~/.profile`, `~/.bash_profile`, `~/.zprofile` or `~/.zshrc` may be absent when the session starts. On a Linux remote machine that needs a proxy or CA certificate, two messages point to this area: `The connection from <host> to the API failed` and `Claude Code on <host> couldn’t verify the API connection’s certificate`. The remedy is to define the variables in that machine's `~/.claude/settings.json`, without removing the keys that the file already has.

The third is specific to a remote Mac. macOS can deny the session access to the Mac's local network. A command that contacts another device on that network then reports `No route to host` inside the session, while the identical command works over `ssh` in a terminal. A successful terminal test therefore doesn't rule out this cause.